**Q: Claude Tag unavailable for our org. We have ZDR. Related?**

Yes. Claude Tag, the Claude app for Slack channels, isn't available in a Claude organization that has any of these:

- Zero Data Retention (ZDR)
- Customer-managed encryption keys
- The HIPAA configuration applied to Claude Code (local mode) and Cowork (local mode)

Any one of the three is enough to make it unavailable. The alternative is to ask your account team about creating a separate Claude organization without those policies, and to connect your Slack workspace to that separate organization instead. If you are a healthcare organization, keep in mind that Claude Tag is not covered by Anthropic's Business Associate Agreement, so protected health information still has to stay out of whatever Claude can read.